**Mouse tool-use blocks in the beta Messages API's computer toolset**

`BetaComputerLeftClickToolUseBlock`, `BetaComputerLeftMouseDownToolUseBlock`, `BetaComputerLeftMouseUpToolUseBlock`, `BetaComputerMiddleClickToolUseBlock` and `BetaComputerMouseMoveToolUseBlock` are objects in the Claude API's beta Messages reference. Each one represents a call to a mouse action, and all five have the same fields. `type` is `"tool_use"`, which is also its default. `id` is a string that must match `^[a-zA-Z0-9_-]+$`. `input` has a type specific to the action, `name` holds the action's name, and `toolset_name` is `"computer"`. The `caller` field is optional.

```json
{
  "type": "tool_use",
  "id": "call_1",
  "input": { "coordinate": [640, 360] },
  "name": "mouse_move",
  "toolset_name": "computer"
}
```